# Lab notebook: a week of click experiments with `computer_toolset_20260801`

Setup: a Claude API agent operates a photo editor through the computer use toolset, which supplies screenshot, mouse and keyboard actions that our code executes.

**Monday.** On a MacBook with a Retina display, all clicks were displaced in the same direction. Claude's coordinates refer to the pixels of the screenshots we return, and we were applying them to a display of another size. We now multiply by screen size divided by screenshot size and account for the 2x device pixel ratio.

**Tuesday.** To save tokens we tried very small screenshots, and accuracy dropped across the whole interface. That pattern points to a resolution that is too low. We returned to 1280x720 as the baseline.

**Wednesday.** On the 4K workstation, clicks reached the correct toolbar but missed its tiny icons. Three causes fit a near miss: a very small target, detail lost when downscaling a 4K or larger source, and a distorted aspect ratio. Our resize step stretched the image, so we fixed it to preserve proportions. Capturing at lower DPI and cropping to the relevant region remain as options.

**Thursday.** Our entry carried `"configs": {"zoom": {"enabled": false}}` because we had never implemented zoom. On the earlier tool `enable_zoom` defaults to `false`, whereas the toolset enables zoom unless told otherwise, so an environment must either implement it or switch it off. We wrote the `zoom` handler and removed `configs`, which lets Claude view a region at full resolution.

**Friday.** One run hit "Export As" when we wanted "Export". A wholly wrong element usually means an ambiguous instruction or look-alike neighbors. We reworded the prompt to give color and position, on the pattern of "the blue Submit button in the bottom-right", and split the task into smaller steps.